Who the Team and Enterprise data deletion guidance is for

Before relying on Anthropic's explanation of deleting data sent through Claude Team and Enterprise plans, check which kind of product is in use. That explanation, which says deleted chats leave the visible history while backend systems also retain data, was written with commercial products in mind rather than consumer ones. Claude for Work and the Anthropic API are examples of what Anthropic classes as commercial products.